**Design note: a change history for Claude Approvals and Claude Code Review**

*Goal.* Show engineering leads when Claude Approvals or Claude Code Review settings changed, using the activity feed of the Claude Compliance API at `GET /v1/compliance/activities`.

*Claude Approvals, whole organization.* `claude_code_approvals_org_settings_updated` records the feature being set on or off for the entire Claude organization. The history view must display the actor, because the actor explains how the change happened:

- A person set the value in the organization's settings.
- A `system_actor` indicates that a policy file in one of the organization's repositories turned it on.
- An `anthropic_actor` indicates that Anthropic staff turned it off.

The second and third cases occur only where the organization had no saved value for the setting.

*Claude Approvals, one GitHub organization.* `claude_code_approvals_org_policy_updated` has a narrower scope. An admin changed the organization policy setting for a single GitHub organization, either whether its policy applies or which repository holds it. We show these rows apart from the on/off rows.

*Claude Code Review.* Five types feed this panel. `claude_code_review_config_updated` marks the configuration being enabled or disabled for an org. `claude_code_review_repository_added` and `claude_code_review_repository_removed` track which repositories belong to the org-level configuration, and `claude_code_review_repository_updated` tracks changes to a repository's configuration. `claude_code_review_promo_enrolled` is written when an organization admin enrolls the organization in a promotion, for example by claiming promotional credits.

*Query.* All seven values go in `activity_types[]`. That filter cannot be combined with `exclude_activity_types[]`, so the design uses inclusion only.